Two interviews are enough to suggest a hypothesis but not enough to support a conclusion. That example accompanies a broader instruction to Claude: say plainly how much confidence each research finding deserves. The example and the instruction both belong to the synthesize-research skill, the part of Anthropic's product-management plugin that handles interview notes, survey responses and support tickets.